**A member's `auto_raise.expires_at` was yesterday, yet the row still shows the higher limit. Is the API returning stale data?**

A past timestamp there is expected behavior. In List Effective Spend Limits (`GET /v1/organizations/spend_limits/effective`, the Claude API endpoint for Claude Enterprise organizations), `auto_raise` describes an automatic raise on a member's per-user limit. Its `expires_at` field is an RFC 3339 datetime, such as `"2019-12-27T18:11:19.117Z"`, marking when the raise expires, which is the start of the limit's next period.

The amount doesn't drop at that instant. The limit keeps the raised amount until Anthropic reverts it some time later, so `expires_at` can lie in the past while the raised `amount` is still in place. Read the row's `amount` for the current limit instead of inferring it from the timestamp.